Subtitle jobs at a film-translation service take two routes. Most need a refused request retried from inside the SDK. A few newer jobs set the `fallbacks` parameter on the request itself. The developer would like a single Python client for both routes.

One client can't serve both. The retry inside the SDK is client-side fallback, beta middleware for the Messages API that resends a refused request to the next listed model. On a client that carries this middleware, any request that sets `fallbacks` raises an error. Those requests have to come from a second client that has no middleware:

```python
from anthropic import Anthropic, BetaRefusalFallbackMiddleware

retrying_client = Anthropic(
    middleware=[BetaRefusalFallbackMiddleware([{"model": "claude-opus-4-8"}])],
)
plain_client = Anthropic()
```

Ordinary jobs call `retrying_client.beta.messages.create`, since the middleware handles the beta Messages methods. Jobs that set `fallbacks` go through `plain_client`.